An event-catering company runs one assistant on the Messages API and is building a second with Managed Agents. The developer wants both to read venue pages from links and keeps searching the agent setup for a switch to turn that on.

The web fetch tool is enabled differently in the two products. In Managed Agents it is part of the agent toolset and is on by default, so nothing has to be added. It comes without three options there: `max_uses`, `citations` and `cache_control`.

On the Messages API, web fetch is enabled by adding a `web_fetch` tool to the request's `tools`, as in this Python SDK entry:

```python
tools=[{"type": "web_fetch_20260318", "name": "web_fetch"}]
```

If the caterer depends on `max_uses`, which limits the fetches in a turn, that cap is not available in the Managed Agents assistant.